**Why Claude Code's requests keep changing shape at the gateway**

A gateway operator may notice an unfamiliar `anthropic-beta` value, a request body field that wasn't there before, or occasionally a new header beginning with `anthropic-` or `x-claude-code-`. This is how Claude Code delivers the capabilities it gains over successive releases. No inventory of headers and fields taken today stays complete, so an LLM gateway built for Claude Code should handle both request headers and body fields as open lists rather than closed ones.